**Can I pass `listed.tools` from my MCP server directly into the worker's `tools`?** *Python, self-hosted Claude Managed Agents worker.*

Convert them first. The worker accepts runnable tools, and `async_mcp_tool(tool, mcp_session)` turns a listed MCP tool into one, using your open MCP session. The `tools` argument is a factory that receives `env`, so return the converted tools from it along with the built-in toolset:

```python
from anthropic.lib.tools.agent_toolset import beta_agent_toolset_20260401
from anthropic.lib.tools.mcp import async_mcp_tool

listed = await mcp_session.list_tools()
mcp_tools = [async_mcp_tool(tool, mcp_session) for tool in listed.tools]
```

Then give `EnvironmentWorker` this argument:

```python
tools=lambda env: [*beta_agent_toolset_20260401(env), *mcp_tools]
```

The same tools must also be declared on the agent as custom tools. Managed Agents is in beta.